**`com.anthropic.core.RequestOptions` and its neighbors**

`com.anthropic.core.RequestOptions` is the fully qualified name of the Anthropic Java SDK class that carries options for one call. It sits directly in `com.anthropic.core`. The three OpenTelemetry classes used alongside it, `OpenTelemetryContentMode`, `OpenTelemetryOptions` and `OpenTelemetryRequestOptions`, live one level deeper, in `com.anthropic.core.opentelemetry`.

```java
import com.anthropic.core.RequestOptions;
import com.anthropic.core.opentelemetry.OpenTelemetryContentMode;
import com.anthropic.core.opentelemetry.OpenTelemetryOptions;
import com.anthropic.core.opentelemetry.OpenTelemetryRequestOptions;
```